The owner of a specialty insurance brokerage is deciding between a general-purpose support bot and an agent shaped around his line of work. Shashi Upadhyay, President of Product, Engineering and AI at Zendesk, takes a clear side. "The era of generic, one-size-fits-all AI agents is over. The best agents are specialists: deeply grounded in the work, the industry, and the business they serve," Upadhyay said. Zendesk's custom agents, which its customers create for the service work specific to their business, follow that view. Upadhyay also described their progress: "Our custom agents powered by Claude are taking on more complex work, earning trust, and driving more measurable impact for our customers." These statements are Upadhyay's assessment as a Zendesk executive.